Staring at a storage bucket in Google Cloud, the developer of a travel itinerary planner doesn't know which folder to refresh. She has sent a handful of trial prompts and wants evidence that something was written.

Her workspace uses Enterprise Frontier Safeguards (EFS), in beta, on Claude Models on Google Cloud (Anthropic managed). The setup check points to one location. Inside the bucket, she opens her organization's folder and looks for new objects under this path:

```
safeguards-data/slab/
```

The objects that test requests produce are Sealed Safety Data, one of the kinds of data that the workspace was set to store in the bucket. She notes when the first new object lands under that path. That moment starts the 10-minute period during which the workspace should still receive only test requests.